**I'm thinking about adding the DoubleVerify plugin to Claude. Is it just a connector to DoubleVerify's server, or does it come with anything else?**

It comes with more than the connector. The DoubleVerify plugin for Claude, which is marked Beta in the Claude marketplace, bundles one connector and three skills. The connector is named Dv and connects to mcp.doubleverify.com. The three skills are dv-feedback, dv-program-context and dv-reporting. In brief, dv-feedback logs feedback that a user asks to send, dv-program-context settles which program a chat should use when a DV data tool needs a `program_id`, and dv-reporting is the skill that must be loaded before any DV MCP tool is called.